A freelance developer maintains a homework-feedback tool for a language school. She has learned that the model behind it is going away and has two questions: what should replace it, and is there a list of steps so that she does not have to guess?

Anthropic answered both in its September 30, 2026 notice deprecating Claude Sonnet 4.5. Its recommendation was direct: "We recommend moving to Claude Sonnet 5.5." For the steps, Anthropic pointed to its migration guide, which has a checklist for each starting model, meaning the model that an application is moving away from. Her starting model is Claude Sonnet 4.5, so that is the checklist she follows on the way to Claude Sonnet 5.5. The timing matters because Claude Sonnet 4.5 retires on the Claude API on November 30, 2026, and the notice said that applications still calling it need to change before that date to keep working.